A university investigator has NIH funding for a Phase 3 drug trial and wants a ready outline for the statistics chapter of her protocol instead of inventing headings. FDA-Clinical-Protocol-Template.md provides one. The file is an asset of the clinical-trial-protocol skill in Anthropic's GitHub repository anthropics/healthcare. It is a suggested protocol format for Phase 2 and 3 trials funded by the National Institutes of Health (NIH) and conducted under an FDA Investigational New Drug (IND) or Investigational Device Exemption (IDE) application.

Its Section 9.4, Statistical Analyses, includes 9.4.3 Analysis of the Secondary Endpoint(s), 9.4.4 Safety Analyses, 9.4.5 Baseline Descriptive Statistics and 9.4.6 Planned Interim Analyses. The template says a common structure facilitates review by oversight entities. She keeps every heading in the same order, marks any that do not apply as not applicable, and deletes the italic instruction text.